Seeing requests arrive at your model gateway with `-with-response-stream` on the end of the address means that a self-hosted Claude Managed Agents server is sending streamed calls. The server takes the URL you configured, where the `{model}` placeholder marks the model ID's position, and adds that suffix. This happens with `inference.provider: gateway` when `inference.gateway.format` is `bedrock-invoke` and `inference.gateway.streaming` has been set to `true`. Streaming starts out `false` for this format, so a server left at the default sends its calls to `inference.gateway.url` without the suffix.